**Q: A lot of the private rounds I follow never publish a valuation. Does the S&P Global funding-digest slide just show an empty pre-money box at the top?**

It doesn't. The funding-digest skill in the S&P Global plugin (anthropics/financial-services repository) puts four stat cards, which are large-number callouts, in the top row of its slide. By default they show Total Raised, # Rounds, Avg Pre-Money Valuation and Largest Round. If pre-money valuations are mostly undisclosed, the skill tells Claude to substitute a different metric. The two examples it offers are Median Round Size and # New Unicorns, a new unicorn being a company whose post-money valuation crosses $1B.